**A run had more to read than one run can handle** is a reason for a missing classifier answer in Claude Approvals, the check on GitHub pull requests that reports who still has to approve. A large diff is one example of what causes it. The next step is to try a smaller pull request. To confirm that this is the reason, open **Classifier results** in Claude's comment on the pull request, which gives each run's state.